**Q: Does Claude's monthly recap tell me what I really worked on, or is it just "great job this month" fluff?**

It is specific to you. The recap opens with a short headline and a paragraph describing your month with Claude, and these name the actual work and themes from your conversations instead of offering generic praise. A separate part called "What you used Claude for" gives a proportional breakdown of the themes and topics you brought to Claude over the period, each with a short description and a percentage. Sensitive or distress-related topics are treated differently: recaps are designed not to lead with them or itemize them with counts or percentages. The recap needs memory turned on and a Free, Pro, Max, or Ultra plan.